The connect form for the Claude Tag Stripe connector has two fields. **Claude's secret key** takes the key created in Stripe, which should be a restricted key with read-only resource permissions. **Allowed websites** holds the host that the connector is allowed to reach, and it is preset to `api.stripe.com`. The form appears after an admin clicks **Add** and selects **Stripe** on the **Claude's connectors** tab.